**New to this: is `retry-after` in milliseconds, and who is supposed to act on it?**

It's in seconds. When you exceed a Claude Managed Agents (beta) rate limit, the API responds with HTTP `429`, an error body whose inner `error.type` is `rate_limit_error`, and a `retry-after` header saying how many seconds to wait before trying again. A value of `10` means ten seconds.

Who acts depends on your client. The Anthropic SDK reads the header and retries automatically, so a Python call like `client.beta.agents.create` needs no extra code for this. With raw HTTP requests the job is yours: read `retry-after`, wait that many seconds, then resend the request.